**The `o` key in the Claude Code ctrl+o transcript**

Pressing `o` inside the ctrl+o transcript lets you read messages from before a compaction of the conversation. Claude Code 2.1.361, dated January 6, 2027, added this key as a way to reach those earlier messages outside fullscreen. Open the transcript with ctrl+o first, then press `o`.